**Identifying the polling worker for Console metrics**

Console tracks aggregated work metrics at the level of a self-hosted environment on the Claude API, and a poll request can state which particular worker sent it in support of that tracking. The worker's unique identifier travels as a string in a request header named `Anthropic-Worker-ID`. Sending it is optional. The header belongs to Poll for Work, the beta route `GET /v1/environments/{environment_id}/work/poll`, which the pre-built environment worker included in the SDKs and CLI calls on its own.